**A silent Claude Code install and how to check it**

Nothing appears to happen for a while after the native install command for Claude Code starts, because it shows no progress while downloading. Once the installer has finished, the proof of success is a version number with `(Claude Code)` after it. To see that output, open a new terminal window and run:

```bash
claude --version
```